A graduate student wrote a small script that she starts on her own laptop so Claude can call it, and now her lab-mates are asking for a copy. The `build-mcp-server` skill in the mcp-server-dev plugin has a clear view of this kind of local stdio MCP server, a script launched via `npx` or `uvx` on the user's machine. It is fine for personal tools and prototypes but not recommended for distribution. The skill gives three reasons: users need the right runtime, the author can't push updates, and the only distribution channel is Claude Code plugins. Claude is told to recommend it only as a stepping stone. If she insists, Claude should scaffold it but note the upgrade path to MCPB, a local server packaged with its runtime so users don't need Node or Python.